A novelist has spent weeks discussing a manuscript with Claude through a script her nephew wrote. The history has grown very long, and he wants to swap it for a summary and carry on from there.

`BetaSummarizeCompaction` in the beta Messages API of the Claude API does this. It compacts the whole conversation and returns a signed `compaction` block. The block comes back alone, with no other content beside it.

Using it takes two requests. The first carries the parameter and yields the `compaction` block, which the script stores. A later request sends that block back as the first item in `messages`, in place of the messages it summarizes. The nephew therefore drops the old exchanges from the list instead of sending them alongside the block, and the block must lead the list.